# Incident review: two failures after adding a proxy to a Python service

**Background.** A team calls the Claude API through the Anthropic Python SDK and records outbound traffic with OpenTelemetry's `HTTPXClientInstrumentor`. An engineer set out to send that traffic through a proxy.

**First failure.** The initial change built a client from the `httpx` package and handed it to `Anthropic` as `http_client`. The SDK raised a `TypeError`. Its requests travel over `httpx2`, an API-compatible fork of `httpx`, and `http_client` accepts only `httpx2` clients. The team switched to `DefaultHttpxClient`. A raw `httpx2.Client` would also have been the right type, but `DefaultHttpxClient` preserves SDK defaults such as timeouts and connection limits. The async counterpart is `DefaultAsyncHttpxClient`, preferred over `httpx2.AsyncClient` for the same reason.

**Narrowing the change.** Only one code path needed the proxy. The constructor is one place to supply `http_client`, and `with_options()` supplies it per request:

```python
client.with_options(http_client=DefaultHttpxClient(...))
```

**Second failure.** While verifying the fix, the engineer found that the instrumentor had captured none of the SDK's calls. `HTTPXClientInstrumentor` patches `httpx` itself, so `httpx2` traffic passes it by unless something intervenes. Sentry's `httpx` integration, `respx` and `pytest-httpx` share this default blind spot.

**Resolution.** These lines moved to the very top of the service's entry point:

```python
import httpx2

httpx2.alias_httpx()
```

After the call, `import httpx` yields `httpx2` everywhere in the process, so the instrumentor patches the library that the SDK really uses.

**Follow-up items.**

1. Keep a single `httpx2.alias_httpx()` call, at startup, ahead of any import of `httpx`.
2. Tell module owners that the alias covers the entire process.
3. Reject changes that pass an `httpx` client as `http_client`.